**Limited-availability and invitation-based models on Agent Platform**

Some models on Claude Models on Google Cloud (Google managed) come with access conditions. Limited availability applies to Claude Mythos 5.2 (`claude-mythos-5-2`), Claude Mythos 5.1 (`claude-mythos-5-1`) and Claude Mythos 5 (`claude-mythos-5`). The research preview that goes to invited customers is Claude Mythos Preview, described under Project Glasswing at anthropic.com/glasswing. The Fable models with the same version numbers are not marked as limited availability; a request selects them with `claude-fable-5-2`, `claude-fable-5-1` or `claude-fable-5`.